A technology lead at an asset manager has two worries about an AI rollout: how the tool will fit into researchers' workflows, and how to deploy it across many teams rather than one pilot desk. Both topics appear in the on-demand webinar from Anthropic and British Columbia Investment Management Corporation (BCI) on Claude's Financial Analysis Solution. For the first, its agenda offered a deep dive into financial MCP integrations, which Anthropic says create seamless research workflows and transform how that research is done. For the second, it covered implementation best practices, which Anthropic calls "Proven strategies for deploying advanced financial analysis solutions at scale." Anthropic presents the session as pairing product innovation with implementation strategies from the field, with speakers from both Anthropic and BCI.